**Q: `vaults().create` for Managed Agents, Java SDK. What goes in, what comes out?**

In goes a `VaultCreateParams`. Out comes the new vault, the Claude Managed Agents object that holds MCP server credentials. Anthropic's example builds the params with two things: a `displayName`, which is a readable label such as "Alice", and `metadata`, which holds your own key-value entries.

```java
var vault = client.beta().vaults().create(VaultCreateParams.builder()
    .displayName("Alice")
    .metadata(VaultCreateParams.Metadata.builder()
        .putAdditionalProperty("external_user_id", JsonValue.from("usr_abc123"))
        .build())
    .build());
System.out.println(vault.id()); // "vlt_01ABC..."
```

The returned `id()` has the form `vlt_01ABC...`. Later calls refer to the vault by that value, including adding a credential, attaching the vault to a session with `.addVaultId(...)`, and archiving it. The method is part of the beta API, which is why the path starts at `client.beta()`.